To keep one set of instructions, Marcus made his repository's `CLAUDE.md` a symbolic link to `AGENTS.md`. When he asks Claude Code to add a rule to `CLAUDE.md`, the edit is refused with `it is a symbolic link. Write to the link's target path instead`.

Claude Code doesn't write where the requested location is itself a symlink; the message steers Claude to the target, here `AGENTS.md`. When another writer opening the file catches the same condition, as with a symlinked `.mcp.json`, the wording is:

```text
Refusing to write through symlink: <path>. Resolve the symlink and pass the real target path explicitly.
```

A third variant, `Refusing to write into symlinked directory: <path>`, appears when the folder holding the file is a link, such as a project's `.claude/` directory pointing elsewhere. Marcus can ask Claude to use the resolved path. Before v2.1.251, only the last two of these three messages appear.